**Q: The ring under the message box in Claude Desktop's Code tab used to show my context usage. Where did that go?**

It moved to the session rail. Claude Desktop v2.42304.0 (2026-10-15) added this rail to the right of the conversation, with cards including environment, context, connectors, outputs, changes, servers and background tasks. On plans with usage limits, the ring changed to show plan usage, and context usage went to the rail's Context card.

If the rail is hidden, use the Show session rail button at top right. Right-click a card's header to choose which cards show. Third-party deployments did not get the rail in that release; it reached them in v3.1623.0 (2026-10-20).